**Q: Is it right that Anthropic claimed tenfold growth for Claude among Japanese companies?**

Yes. In announcing the reseller program for the Claude Partner Network, Anthropic said that in Japan alone the number of enterprises using Claude had increased tenfold since October 2025. The figure counts enterprises using Claude and applies to Japan. In the same announcement, Anthropic said that partners in Japan and Korea had delivered some of the most sophisticated Claude deployments. Those two countries are where the reseller program, under which partners sell Claude to their own customers, launched with nine initial partners.